Your retrieval step has returned five passages from a knowledge base, and Claude should answer from them with references. Decide first how precise those references must be. If a reference should be able to single out one sentence of a passage, send five plain text documents, one per passage, and the Claude API will divide each into sentences. If the passages should not be cut up further, or you prefer to subdivide them by your own rules, use custom content document(s). This is how RAG (retrieval-augmented generation) chunks map onto document types in the citations feature.